**How tools come to be counted as read-only**

An MCP server that sets a tool's `readOnlyHint` annotation to `true` makes that tool's calls count as read-only in Claude Code. For Bash, the command has to pass the built-in read-only command check. Some tools need no condition, since Read, Grep, Glob, and WebSearch are among those whose calls are always reported read-only. A mod's `tool.check` hook sees the outcome, on Claude Code v2.1.304 or later, in `e.isReadOnly`.